**I've been pasting `--since=15m` into every log check for our Claude Enterprise MCP tunnel. One window fits all, right?**

No, the three checks use different windows. The connection check, which searches `tunnel-client` for `relay authenticated`, sets no time filter. The tool-call test reads the last 2 minutes of `mcp-proxy` and must run within 2 minutes of the call. Failure tracing reads the last 15 minutes of both `tunnel-client` and `mcp-proxy`.

The flag is also written differently per tool. The `kubectl logs` commands for Helm use an equals sign (`--since=2m`, `--since=15m`), and the `docker compose logs` commands use a space (`--since 2m`, `--since 15m`):

```bash
kubectl -n mcp-tunnel logs -l app.kubernetes.io/component=gateway \
  -c mcp-proxy --prefix --tail=-1 --since=2m | grep "request completed"

docker compose logs --since 2m mcp-proxy | grep "request completed"
```